Connection direction and request direction are two separate ideas in MCP tunnels on Claude Platform (research preview). Connection direction is outward: the connector cloudflared dials from your network to Cloudflare's edge servers, and the link stays open. Request direction is inward: Anthropic sends MCP requests over that established link toward your MCP servers. When a tunnel is called "outbound-only", the label covers the first of these and says nothing about which way the requests travel.